**Following one agent's output in a terminal with the Python SDK**

Watching a single agent of a Claude Managed Agents multiagent session (beta) takes two checks per event. If the type is `agent.message`, go through `event.content` and print the blocks whose type is `text`. If the type is `session.thread_status_idle`, leave the loop. The events come from `client.beta.sessions.threads.events.stream`, which does not resend anything emitted before the connection opened.

```python
with client.beta.sessions.threads.events.stream(thread.id, session_id=session.id) as stream:
    for event in stream:
        if event.type == "agent.message":
            for block in event.content:
                if block.type == "text":
                    print(block.text, end="")
        elif event.type == "session.thread_status_idle":
            break
```